**Q: We left "Block requests that mint new credentials" on for our Google Cloud identity in Claude Tag, so Claude can't create credentials through BigQuery's MCP server either, right?**

Not necessarily. In Claude Tag's federated agent access, that setting doesn't check which tool Claude calls at a Google API's Model Context Protocol (MCP) endpoint, such as `https://bigquery.googleapis.com/mcp`. The block refuses some services entirely, for example Secret Manager and IAM. On any service it doesn't refuse entirely, Claude can call whichever MCP tools IAM allows, including tools that create or read credentials or run commands. The block is best effort and doesn't replace least-privilege IAM. To close this gap, withhold the `mcp.tools.call` permission from the identity and its service account, and tighten **Allowed hosts** and **Path prefixes** on each Google Cloud connection that applies in the channel.